**Q: Someone filed a bug saying the `anthropic` gem crashes while loading on JRuby. CI never runs JRuby, so how much attention does that report deserve?**

Real attention. The `anthropic` gem supports Ruby 3.2+, and users also run it on Ruby 4 (Prism) and JRuby, neither of which CI covers. Both runtimes have broken on load-time edge cases before, such as bytecode precompilation of unusual syntax and constant resolution during `require`. Because of that history, the CLAUDE.md guide in anthropic-sdk-ruby tells contributors to "keep load-time code boring and take reports from those runtimes seriously."